**We're not sure our next feature will make its date, and we have a few open bugs. My instinct is to tell customers something loose like "later this quarter" rather than a day. Does that match the guidance in Anthropic's product-management plugin?**

Yes. For customer updates, the plugin's stakeholder-update skill says to be honest about timelines without overcommitting, and it uses almost your wording: "Later this quarter" is better than a date you might miss.

The bugs face a two-part test. The skill says a known issue belongs in a customer update only if it affects customers and you have a plan for resolving it. An issue that fails either condition stays out of the update.